Halfway through a long code review on the Claude API, a developer needs Claude to think differently about one file and does not want to lose the prompt cache. Editing `thinking.type` or `budget_tokens` is the wrong tool for this, because either edit causes a miss on the cached messages. Two options leave tools, system prompt and messages cached. The developer can write the extra direction into the latest user message, or append per-message effort to the conversation.